One primary objective paired with one primary endpoint, the latter given with its measurement timing, anchors the trial summary. Around them Claude lists 2-4 secondary objectives and 2-5 secondary endpoints, each endpoint with timing, and adds exploratory items only where applicable: 1-3 exploratory objectives and any exploratory endpoints. Both bulleted lists are required to match Section 4 of the protocol exactly. These counts apply to the Synopsis in the clinical-trial-protocol skill, part of Anthropic's anthropics/healthcare GitHub repository.